A coding agent moves from planning to implementation by swapping its instructions and tool set, then resending its saved history. The request fails with a 400 error that says "bound to a different conversation".

The agent uses message threads (beta on the Claude API, header `message-threads-2026-08-12`), where new `system` or `tools` values require a fresh create request containing the full conversation. On a model with preserved thinking, that change makes the conversation's existing `thinking` and `redacted_thinking` blocks invalid, and sending them can trigger this error.

The agent should filter both block types out of the history before the request with `"thread": {"type": "create"}`. The same filtering applies to any later replay, meaning a resend of the full conversation after a `thread_not_found` 404. A model with preserved thinking then answers without that earlier reasoning.